`last_error` and `last_error_at`, two fields in `delivery_health.traces` of the Anthropic Terraform provider's `anthropic_beta_telemetry_destination` data source, always change together: one holds the message for the most recent failed delivery of spans and the other holds its time. A successful delivery afterwards doesn't clear either. To tell whether a delivery has succeeded since the failure, compare timestamps: when `last_success_at` is later than `last_error_at`, it has.